A language-tutoring app renders partial answers from raw strings and finished answers from message objects, so its Python backend maintains two rendering paths. The developer would like one object shape for both.

The Python SDK for Claude Managed Agents (beta) provides `accumulate_managed_agents_event(snapshot, event)`. On a stream opened with `event_deltas=["agent.message"]`, this helper folds each `event_start` or `event_delta` preview event into a snapshot, which is an `agent.message` holding the text received so far. When the buffered `agent.message` arrives, it replaces the snapshot. Both stages expose `content` blocks, so one renderer serves them.

The Python helper does not store snapshots by event, so the developer keeps a dictionary keyed by event ID:

```python
previews: dict[str, BetaManagedAgentsAgentMessageEvent] = {}
```

Each call receives the stored snapshot for that ID, or `None` when there is none, and a result that is not `None` is saved back during the preview.